A first-year analyst has been told to put together names of possible acquirers for a logistics company by Friday. He has Anthropic's Investment Banking plugin from the anthropics/financial-services repository and wonders what to type to get the right help from Claude.

The plugin gives him two routes. Its buyer-list skill triggers on the phrases "buyer list", "buyer universe", "potential acquirers", "who would buy this", "strategic buyers" or "financial sponsors", so a request worded with one of them matches the skill. The plugin also has a command that produces a strategic and financial buyer universe, with the company's name in place of the bracket:

```
/buyer-list [company]
```

If the plugin is not yet loaded, its README gives this installation command:

```bash
claude --plugin-dir /path/to/investment-banking
```